**One place for Claude Code, Cowork, and custom agent traces**

Suppose a team already watches its Claude Code or Cowork activity in an observability tool and then builds its own agents on the Claude Platform. It does not need a second place to look, because those agents can show up in the same tool. Anthropic said so on October 14, 2026, when it announced OpenTelemetry (OTel) traces from Claude Managed Agents, the Messages API, and Anthropic SDKs in public beta.